**`deployments.run` starts runs; a different permission reads them**

`deployments.run` is the IAM permission checked on `POST /v1/deployments/{deployment_id}/run`, the route that triggers a deployment on Claude Models on Google Cloud (Anthropic managed). `roles/claude.admin` and `roles/claude.user` include it. Looking at deployment runs is handled elsewhere: `GET /v1/deployment_runs` and `GET /v1/deployment_runs/{deployment_run_id}` fall under `deployments.get`. That read permission is in all three predefined roles, `roles/claude.viewer` included.